**Q: The Claude Agent SDK keeps my conversation history for me. Can I ignore the append-only rule for Claude Opus 5.6?**

Don't assume so. When a product such as the Claude Agent SDK manages your history, you need to find out whether the prefix check affects you. That check runs when a thinking block is sent back: the API confirms that the `system` prompt, `tools`, and messages before the block haven't changed, and by default a failing request gets a 400 error.

Append-only means adding to the end of a conversation and leaving earlier turns as they are. Claude Opus 5.6 and Claude Sonnet 5.6 share this rule. It also holds when a conversation switches models, so a move from Claude Sonnet 5.6 to Claude Opus 5.6 must keep earlier turns unchanged.